**UNC paths in fullscreen rendering**

A network (UNC) path, for example `\\server\share\file.ts`, appears as plain text without a link in the Claude Code CLI's fullscreen rendering, which is a research preview. Other URLs and file paths open with `Cmd`-click on macOS or `Ctrl`-click on Linux and Windows, but Claude Code leaves UNC paths unlinked because opening a network path can send your Windows credentials to the host that the path names.